Streaming in the Claude Messages API, which delivers a response incrementally, is available as a stable feature on these platforms:

- Claude API
- Amazon Bedrock
- Amazon Bedrock's `bedrock-runtime` endpoint
- Claude Platform on AWS
- Claude Models on Google Cloud (Anthropic managed)
- Claude Models on Google Cloud (Google managed)
- Microsoft Foundry

The `bedrock-runtime` endpoint differs from what the Claude API does in one respect: it does not stream plain server-sent events.